**`session_thread_id` spellings and the link to a run**

`session_thread_id` is the field by which a thread status event in Claude Managed Agents (beta) names its thread. The SDK spellings are `sessionThreadId` in Java, `sessionThreadID` in PHP, and `SessionThreadID` in C# and Go. To connect that thread to a workflow run (one execution of an agent-written program whose agents each work in a thread), look at the thread's `session.thread_created` event. The thread belongs to the run whose `workflow_run_id` that event had.